**Q: Since redefining a tool under the same name replaces it, can I swap in a completely different kind of tool and keep the name?**

No. Under the Claude API beta `inline-tools-2026-09-15`, reusing a name for a different type of tool returns a 400 error.

Same-name replacement is meant for a narrower case. When you append a `role: "system"` message with a `tool_addition` block carrying a full definition, and that definition changes an existing tool's description or schema, it takes over from that message on. A change in tool type falls outside this. Give the new tool a name of its own, and if the old one is no longer wanted, withdraw it with a `tool_removal` block by reference.